As a beta on select Claude models, thinking titles need an explicit opt-in on every request: the beta header `thinking-display-titles-2026-12-01`. A thinking title is a brief line, streamed by the Messages API, that names what Claude is working on during its reasoning. Titles work on Claude 4 and later models with adaptive or extended thinking. The Python SDK takes the header as an argument to `client.beta.messages.stream`:

```python
betas=["thinking-display-titles-2026-12-01"]
```